**Three Voices Behind Ask Aya**

Anthropic's case study of the National Domestic Workers Alliance (NDWA) quotes three leaders on Ask Aya, the organization's Claude-based support tool for domestic workers.

**Ai-jen Poo, president and co-founder.** Poo describes the risk workers face. In her account the field is a "wild west" that lacks clear work agreements and offers little job security: "Every time you're asking for something, you are risking potentially losing your job." NDWA's know-your-rights trainings, sample contracts, and one-on-one guidance, built over decades, cannot always reach someone who is alone with a problem late at night. On control, Poo says, "My bosses are all domestic workers, and elected from our affiliates," and "If they say no AI, it's no AI." NDWA runs elected leadership councils for nannies, cleaners, and home care workers, and its AI working group meets monthly with the product team on design decisions and content accuracy. Workers picked Ask Aya's name and logo, and they helped design and vet it through the board and council structures used for policy work.

**Alistair Stephenson, Chief Strategy and Impact Officer.** Stephenson names the approach dignity-driven AI, meaning AI that serves the people most affected by technology and does not treat them as an afterthought or a focus group. He called Anthropic's public emphasis on safety "our entryway into the conversation." Privacy then decided the choice of Claude, and the team evaluated user data security first because the workforce includes vulnerable communities.

**Laura Liibbe, Senior Director of Product.** Liibbe reports on trust. "Almost half of our beta testers came into testing very skeptical of AI," she said, "and 50% left feeling more comfortable using Ask Aya than any other chatbot." Among participants who expressed low trust in AI, she said, 93% took concrete workplace action after using it.